**The two optional measures in the security guide**

The organization IP allowlist and the offline review job are the two items that Anthropic's guide to securing Claude Managed Agents (beta) labels optional. The allowlist, set up by an organization admin, limits the IP addresses your requests can come from, and addresses you miss can be locked out. The review job is something you run yourself on a schedule; it reads the events of each session that went idle or terminated.